**Q: Is there a rule of thumb for how much of the Claude prompt cache a given edit destroys?**

A: Yes: everything from the edited level onward. The Claude prompt cache is built in a fixed order, `tools` → `system` → `messages`, and each level rests on those before it. A change invalidates its own level plus every later one.

- Edit `messages`: only the messages cache is affected.
- Edit `system`: the system and messages caches are lost, and tools survive.
- Edit `tools`: the entire cache is lost.

The last case covers any modification to a tool definition, whether you rename the tool, reword its description or alter its parameters.